Where do you ask for streamed turns from Claude's beta tool runner? The answer depends on the SDK language.

- At creation, as a parameter: Python passes `stream=True`, and TypeScript passes `stream: true`.
- After creation, as a method call: C# uses `runner.Streaming()`, Java uses `runner.streaming()`, and Ruby uses `runner.each_streaming`.
- Through a different constructor: Go builds the runner with `NewToolRunnerStreaming` and ranges over `runner.AllStreaming(ctx)`.

Two languages have no entry. Streaming is not currently available with the PHP tool runner, and the Rust SDK ships without a tool runner.